A school district's technology administrator asked for Claude plugin usage from February 1 to February 28, 2026, and later saw that the last day of the month was missing.

The cause is how `ending_date` works on the Claude API endpoint `GET /v1/organizations/analytics/plugins`. It is the exclusive end of the range, a UTC date in YYYY-MM-DD format, so all of February needs March 1:

```
GET /v1/organizations/analytics/plugins?starting_date=2026-02-01&ending_date=2026-03-01
```

`ending_date` is valid only together with `starting_date`. It can be at most today and at most 366 days after `starting_date`. If he leaves it out, it defaults to today. That default is resolved once, when the first page is served, and reused for the rest of the pagination sequence, so the range stays fixed even if he pages past midnight UTC. His API key needs the `read:analytics` scope.